Mei is building an operations dashboard with a table that shows 25 rows at a time. It displays the threads of agent sessions running on Amazon Bedrock. Her first draft sends no page size and trims whatever comes back, on the assumption that the count will always be the same.

That assumption is unsafe. In Claude's beta Managed Agents API on Amazon Bedrock, List Session Threads has an optional `limit` query parameter that sets the maximum results per page, from 1 to 1000. Its default is not fixed, so a caller that needs a known page size should send it explicitly:

```
GET /anthropic/v1/sessions/{session_id}/threads?limit=25
```

With `limit=25`, a page holds at most 25 threads, which fits her table. A colleague writing a bulk export could raise the value as far as 1000, the highest allowed.